A developer building a log-analysis assistant for a web hosting company is drawing an architecture diagram. The agent's shell commands run on company servers, so he draws the command output staying inside the company's box. A colleague asks how the model would then know what a search found.

The diagram needs another arrow. With self-hosted sandboxes, a beta feature of Claude Managed Agents, tool execution happens on your infrastructure, but Claude keeps running on Anthropic's side. Tool inputs and outputs travel to Managed Agents at Anthropic, because the model has to receive each result to choose its next step. Log lines that a command prints as its result therefore reach Anthropic.

Skills and memory stores belong in Anthropic's box as well. Anthropic stores both, and the sandbox on the company server holds a copy for the session.